Group sharing for Claude projects is a beta feature on Enterprise plans that shares a classic project with a group instead of with each member individually. An admin must first turn on "Share resources with this group" in the group's visibility settings. Then click "Share" to the right of the project name, type the group name in the Add people or groups field, and select the group, which appears with a group icon and the label Group. Choose "Can view" or "Can edit" and click "Share".